An agency builds a shopping assistant for a PHP storefront and a booking assistant for a Ruby salon app. Both ship the full chat history to Claude on every turn, and the team wants one approach for the two codebases. Message threads, in beta on the Messages API, store a conversation server-side for a short time so that follow-up requests contain only new messages. The PHP SDK (1.2.0 or later) and the Ruby SDK (2.2.0 or later) each have a helper for it, with different names for the sending method.

```php
$thread = $client->beta->messages->thread(...);
$thread->send([...]);
```

```ruby
thread = client.beta.messages.thread(...)
thread.send_message({...})
```

PHP calls `send` with an array, and Ruby calls `send_message` with a hash. The two helpers otherwise act alike: each adds the `message-threads-2026-08-12` beta header and creates the thread on the first turn.